**For Claude Platform on AWS, do I just set the Bedrock variable in the Claude Agent SDK?**

*It's AWS either way, so `CLAUDE_CODE_USE_BEDROCK=1` should cover it, right?*

No, that variable is for Amazon Bedrock. The Claude Agent SDK treats Claude Platform on AWS as a separate provider option with its own settings. To use it, do three things:

1. Set `CLAUDE_CODE_USE_ANTHROPIC_AWS=1`.
2. Set `ANTHROPIC_AWS_WORKSPACE_ID`.
3. Configure AWS credentials.

Both options rely on AWS credentials, which makes them easy to confuse. The difference is in the environment variables: Amazon Bedrock uses `CLAUDE_CODE_USE_BEDROCK=1`, while Claude Platform on AWS uses the two variables listed above.